Changing the number of seats that a Claude for Government organization holds follows one of two routes, and billing decides which. For an organization that manages its own billing account, the work falls to a Primary Owner, who opens the Billing page and uses **Seats** there. For any other organization, the owner makes the request to a tenant administrator. The read-only Seats page that lists **Assigned** and **Limit** for each seat tier offers no way to do this in either case.